# Interview pacing in the legal-clinic plugin

The cold-start-interview skill in the legal-clinic plugin, part of Anthropic's claude-for-legal repository, gives Claude rules for pacing its setup conversation with a clinic's supervising attorney.

One rule limits batch size. A turn may hold 2–3 answerable prompts, and subparts count, so a single question with 5 subparts is 5 questions. The test is whether the user can answer without scrolling. Structured tap-through questions are preferred where possible because they need neither scrolling nor typing.

Not every question can be tapped. The role and integration checks in Part 0 are tap-through, while the ethical preconditions and Parts 1–5 call for typed answers or uploaded files, Part 4 (seed documents) most of all. For these, Claude is to say "This one needs a typed answer — I'll wait." and hold the next question until the attorney responds.

Typing is itself kept down. Claude is told to assume that a handbook, playbook, escalation matrix, style guide or jurisdiction list is probably written down already, and to ask for a link or paste first. The skill holds that an interviewer who makes people re-type what they have already written has failed the first job of an interviewer.

The attorney also controls when the session ends. Saying "pause" or "stop" prompts Claude to save a partial configuration to `~/.claude/plugins/config/claude-for-legal/legal-clinic/CLAUDE.md`, with `[PENDING]` markers on unanswered fields. Running `/legal-clinic:cold-start-interview` again brings an offer to resume or start over, and answered questions are not to be asked again.